A developer inherits a half-finished project at a climbing-gym chain: Claude Enterprise is to reach a class-schedule MCP server, the team will supply its own certificates, and the tunnel's page shows a leftover entry under **Setup tokens**. That entry comes first.

A setup token lets its holder add or revoke a certificate authority (CA) on an MCP tunnel until the token is revoked or expires. If you use your own certificates, meaning either "Your own CA" or "Your own server certificate", and the tunnel already has a setup token, revoke it and check the tunnel's CAs before setting up certificates.

An Owner revokes the token under **Setup tokens**. Print the CA fingerprint of each install, including stopped ones, and have the Owner compare them with **Certificates**, because revoking a token doesn't remove a CA that it added. Afterward, continue the Docker Compose setup and skip the later revocation step.